**Our saved repo list is six months old. Worst case, the update just fails, right?**

*We stored a Claude Tag Bundle's repositories long ago and want to send them back as they are.*

Failure is the usual result, but it isn't the worst one. Names on GitHub may have changed since you saved that copy. Update Bundle Repositories in the Claude Tag API (beta, Claude Enterprise organizations only) refuses a former name, with exceptions when something else has taken it. If the API accepts the name in one of those cases, the Bundle can end up granting access to a different repository than the one you meant. Call Get Bundle Repositories first, which returns the names GitHub has at request time, and merge your entries into that result.